**Clickable links in the Claude Code status line**

The status line is the customizable bar at the bottom of Claude Code that runs a shell script you configure and shows whatever that script prints. Its output can include a clickable link, for example one that points to the project's GitHub repository. To follow the link, hold a modifier key while clicking: Cmd on macOS, or Ctrl on Windows and Linux. The link then opens in your browser.